**Do I need a prompt trick to make my agent narrate its steps?**

*My research agent on the Claude API runs a dozen tool calls with nothing to display in between. I was about to add "explain each step" instructions. Is the model simply writing no notes?*

It may be writing them where you can't see them. Some models write progress updates, which are notes between tool calls. On the models that do, those notes come back as thinking blocks, and the blocks are empty by default. An interface that renders only `text` blocks, or that receives empty thinking blocks, makes the agent look silent.

The fix is to show progress updates. Not every model writes them, so check that yours does before you rely on them in your interface.